**Comparison: four tool problems in marketing-monday**

The marketing-monday skill in Anthropic's Small Business plugin builds a weekly growth brief from connectors, which link Claude to outside tools. It gives Claude a different response for each of four ways a tool can fall short.

| Problem | What Claude is told to do |
|---|---|
| A connector fails during the run | Name it in the brief's sources line and continue |
| The owner prefers Notion or Canva output, but it is not connected | Fall back to the visual artifact, an HTML page, and say that is why |
| The owner wants a tool that is unlisted or unconnected | Offer `build-connector` |
| The QuickBooks P&L summary shows `totalExpenses` of zero against real rows | Total the rows or `monthlyBreakdown` |

The first two responses both disclose the shortfall. A named gap counts as information, while a silent one would look like good news. When the output tools are connected, a Notion preference yields a page at a named destination that never overwrites, and a Canva preference yields a new Canva Doc each run, named with the date, with tables turned into lists. A docx or md preference yields a DOCX or markdown file.

The third response adds a tool, since the skill treats its named connectors as tested paths and not a wall. `build-connector` checks the connector directory first and connects through Zapier otherwise, never hand-building against a raw API. The connected tool joins as an optional connector under the skill's existing approval gates.

The fourth case differs because the tool returns a figure that can be wrong. Claude is therefore told not to read expenses or margin from that summary at all. The plugin records this as Trap 2 in `shared/quickbooks-report-traps.md`.